After an in-place upgrade to the Claude Team plan, a personal Pro, Max, or Ultra plan may still show as active in Google Play if it was bought there. In that case the user should cancel it in Google Play. Anthropic's part is to request that Google Play cancel the subscription and return the money for unused time, and the usual wait for that refund is one to two weeks.